**One more item for the provider checklist**

Some features of self-hosted Claude Managed Agents depend on which provider handles the server's model calls, and a missing one doesn't always trigger an error, so they are worth checking before you choose or switch. Web tools, region pinning, model fallback, and fast mode are on that list. If your plans include risk detection, add it too: compare your provider with the risk detection availability details.